Claude Sonnet sits in the sweet spot of the Claude lineup, which also includes Claude Opus and Claude Haiku. It offers a balanced combination of intelligence, speed and reasonable cost, and that mix works well for most practical applications. Sonnet is the model family to choose when an application needs balance among these three qualities.